**Sample access request: a federation rule for an MCP tunnel**

*To: identity administrators. From: platform engineering.*

We are deploying an MCP tunnel on Claude Platform (research preview) with the Helm chart, and we need one thing from you: a Workload Identity Federation rule with the `workspace:manage_tunnels` scope.

**Why the rule is needed.** The chart defaults to programmatic access, which it calls Managed mode:

```yaml
setup:
  enabled: true
```

That mode requires the rule, and in return nobody copies a long-lived secret by hand.

**What will use it.** The setup component, which is the `setup` binary shipped inside the `mcp-proxy` image. Under Helm it runs as a pre-install hook Job. It authenticates to the Tunnels API through Workload Identity Federation and then does three jobs: it fetches the tunnel token, generates a CA and a server certificate locally, and registers that CA with Anthropic. The same binary also provides `renew-cert`.

**What those credentials are for.** Our two containers cannot run without them. The tunnel token authenticates the outbound connection made by cloudflared, the tunnel connector. The server certificate is what the proxy, Anthropic's routing container, presents in the inner TLS handshake with Anthropic's back end, and it has to be signed by a CA registered on the tunnel.

**If the rule is not granted.** We would set `setup.enabled: false`, which selects External mode, where no setup component runs. An engineer would copy the token from the Claude Console, create the CA and certificate (with `openssl`, for example), register the CA in the Console, and supply the token and certificate to the containers as secrets.